Mei is designing a database table for the outcomes of grant-application summaries that her foundation sends to Claude in bulk. She sketched one column for "answer" and assumed that every row would have one.

The Claude API's Message Batch results are shaped differently. Each line of the `.jsonl` results file is a `BetaMessageBatchIndividualResponse` with two fields. The first is `custom_id`, a string that identifies the request. The second is `result`, a `BetaMessageBatchResult` that holds the processing result for that request. What `result` contains depends on the outcome: a Message output if processing was successful, an error response if processing failed, or the reason processing was not attempted, such as cancellation or expiration. A line of the last kind looks like this:

```json
{"custom_id": "application-204", "result": {"type": "expired"}}
```

Mei's table therefore needs to allow rows that record an outcome without any answer.